Changing team structure in Zoom IQ involves twelve APIs under one classic OAuth scope. Four act on the team itself: Create Team, Delete Team, Update Team name and Move team to new parent. Four assign or unassign team members and team managers. The last four grant or remove additional access for the current team or target teams. In the Zoom plugin's `classic-scopes.md` (anthropics/knowledge-work-plugins), that scope is described as "team resource read&edit" and named `iq_team:write:admin`.